**My understanding is that the Control Plane plugin for Claude doesn't stop at telling you why a deployment broke, and that it can act on the problem too. Correct?**

Yes. Per its Claude marketplace listing, the Control Plane plugin diagnoses failures from four kinds of evidence: logs, events, metrics, and traces. After the diagnosis, three actions are available on a workload: you can restart it, roll it back, or promote it. The plugin's tool list includes one called `diagnose_workload`. Control Plane is the platform that runs the containerized apps being diagnosed.